The attach step of customer-managed encryption key (CMEK) setup covers three actions for a Legacy ZDR (legacy zero data retention) organization on Claude Platform. You switch the workspace to **Standard data retention** (30 days), you attach your key, and you accept the data retention terms. To reach this step, begin by choosing your CMEK setup page.